Managing a workspace, or registering, verifying and attaching a CMEK (customer-managed encryption) key, is Claude Console work for organizations on Claude Models on Google Cloud (Anthropic managed). Automation written for the Admin API largely doesn't carry over: most of its endpoints are absent on that platform, and Admin API keys can't be used with it.